Anyone looking for the handouts from the Code with Claude session on choosing a model can find them on GitHub, released under the Apache-2.0 license. Anthropic does not maintain these files and does not take contributions to them. The session is titled "Picking the Right Model", and its files sit in the `rightmodel/` directory of the anthropics/cwc-workshops repository.